**Recurring agent runs via Google Cloud: are the creator's permissions re-verified on every run?**

They aren't. The feature is called scheduled deployments, and it's a beta part of Claude Managed Agents on Claude Models on Google Cloud (Anthropic managed). The creator's access is checked when the deployment is created. After that, each scheduled run starts without a fresh check, even if the user or service account behind the deployment has since lost its Google Cloud access.

Say a service account set up a deployment that summarizes open issues, and you later revoke that account's role. The summaries keep coming on schedule. To end them, act on the deployment itself: pause it, update it, or archive it.